SEP-1686, the Model Context Protocol (MCP) Tasks proposal created on 2025-10-20, listed Amazon's code migration tools among its motivating cases. Those tools analyzed dependencies, transformed code away from deprecated runtime features and validated changes across repositories, and a job lasted anywhere from minutes to hours. Developers who wrapped them in MCP servers divided each job into a `create` tool and a `get` tool. The model was then left to manage the job's state and to poll again and again until the job finished.